**Q: I assumed fallback credit tokens were tied to a workspace, but I can't find any workspace in Amazon Bedrock. What is my token attached to there?**

It is attached to your caller identity. Amazon Bedrock, including bedrock-runtime, has no workspaces, so the token is bound to the identity making the call instead. Claude Models on Google Cloud (Google managed) works the same way and for the same reason.

For context, the token comes from a Claude refusal under fallback credit, a beta feature (header `fallback-credit-2026-07-01`) that bills a retry on another model at cache read prices when the retry sends that token. On these two platforms, send the retry under the same caller identity that received the refusal.